**Showing Claude sample inputs for a complex tool**

Some tools take nested objects, have optional parameters, or depend on inputs written in a particular format. For these, the Claude API lets a tool definition carry sample inputs alongside its name, description and schema. The samples form an array of objects, and every one has to validate against that tool's `input_schema`. For a calculator tool whose schema requires a string called `expression`, this fragment supplies one sample through the `input_examples` field:

```json
{
  "input_examples": [{ "expression": "150 * 50" }]
}
```